**Can I add a send-to-user tool to `tools` later, once an async call actually starts?**

Declare it up front. A tool that sends the user a message goes in `tools` on the first request to the Claude API, the same as the wait tool. Its purpose is to carry reports that Claude makes during async work, such as the outcome of one call before it waits on another.

The system prompt needs two instructions: use the tool for such reports, and reply in ordinary text when no call is running.

The Prompting Claude Fable 5 guide has a sample send-to-user tool, and the sample isn't specific to that model. For Claude Opus 5.5 and Claude Sonnet 5.5, their prompting guides cover user-facing progress updates.